**Q: Building error handling for Message Batches on the Claude API. What failure categories can an individual request come back with?**

Nine. When a line in the results file has `result.type` equal to `"errored"`, the nested error object at `result.error.error` has one of these `type` values:

- `invalid_request_error`
- `authentication_error`
- `billing_error`
- `permission_error`
- `not_found_error`
- `rate_limit_error`
- `timeout_error`
- `api_error`
- `overloaded_error`

Each value names the broad category of the error for that single request in the Message Batch. The same object also has a `message` string meant for people to read. Branch on `type`, because the wording of `message` can change.